An engineering lead starts several AI coding jobs at once, walks away, and returns to find that one of them solved the wrong problem from start to finish. Tanner Jones, CEO of Vulcan Technologies, recommended staying watchful when using Claude Code. "Try to scrutinize the chain of thought and watch what it's doing," he said in Anthropic's November 2025 article on YC startups. "Have your finger on the trigger to escape and interrupt any bad behavior." The article added that this becomes especially important when running multiple instances. Its reasoning concerns timing: catching a wrong direction within the first few tool calls saves significantly more time than letting Claude Code complete an entire misguided approach. The lead's fix is to watch the opening steps of each instance and interrupt early.